Having inherited a Claude API agent that sorts maintenance requests for an apartment-management firm, a junior developer is told to make it cheaper. He has a list of ideas but has never seen any of them applied to running code, and he can't tell how to credit a saving to a particular change.

Anthropic's cookbook on cost optimization on the Claude API gives him a worked model. It is a runnable notebook at platform.claude.com/cookbook/cost-optimization-cost-optimization that takes a working agent, applies cost levers individually, and reports the cost per task after every step.

The levers on the Claude Platform come in two kinds. Free wins, such as prompt caching and trimming unneeded tokens, cut spend without touching quality. Tradeoffs, such as model choice and effort, exchange cost for intelligence. He can run the notebook, then repeat its routine on his own agent: one change, then one cost-per-task reading.